**Troubleshooting: replayed thinking blocks are rejected or missing**

*Scope: Claude API models with preserved thinking (Opus 5.5+, Sonnet 5.5+, Claude Haiku 5.5, Claude Fable 5.1 and 5.2, Claude Mythos 5.1 and 5.2), where a `thinking` block carries a `signature` recording the conversation that produced it.*

**A request returns 400 after the transcript passed through storage.** Compare the block you send with the block the API returned. A column length limit that truncated the text, or a formatter that re-wrapped it, yields a modified thinking block, and that is its own 400 error. Also check that nothing reorders the blocks.

**The 400s disappeared, but nobody fixed anything.** Search for a retry handler that strips thinking blocks and resends. If it does this without recording that it happened, it conceals the failure.

**Saved conversations contain fewer blocks than the API returned.** Look for a "skip empty content" rule in the serializer. Empty `thinking` text is the default, and the `signature` is what carries the reasoning, so such a block is healthy. Discarding it is filtering, no different from code that names `thinking` or `redacted_thinking` and removes them on purpose.

**The blocks are intact, but reasoning is lost after loading.** The content around them may have changed. One cause is a replay assembled from database or ORM objects instead of the stored wire JSON. The other is a system prompt or opening message rendered anew on restart, resume, deploy or a template version change.

**Failures cluster around busy or shared entry points.** Inspect how sessions are keyed. With shared session keys or multiplexed users, a block produced in one conversation can be replayed under a different one, where its signature does not describe the surrounding messages.

Confirm any of these suspicions with a pair diff of consecutive requests or the API's response.